**Q: Now that I've found `input_examples` for Claude API tools, can I trim my descriptions and let samples do the explaining?**

Keep the descriptions, since they remain the priority. The optional `input_examples` field is a supplement for tools with complex inputs, nested objects or format-sensitive parameters. It holds an array of example input objects, and each one must be valid against the tool's `input_schema`.

```json
{
  "name": "book_room",
  "description": "Books a meeting room for one date. Use it when the user asks to reserve a room. The date must be written as YYYY-MM-DD. It does not cancel or change existing bookings.",
  "input_schema": {
    "type": "object",
    "properties": {
      "date": {"type": "string", "description": "Booking date, YYYY-MM-DD"}
    },
    "required": ["date"]
  },
  "input_examples": [{"date": "2026-03-14"}]
}
```

The description still states the format rule, and the example shows it applied.